**Q: Beginner question: I keep seeing strings like `compact-2026-09-04` in Claude examples. What are they for?**

Those are beta headers. On Claude Platform, a beta header gives you access to experimental features and new model capabilities before they become part of the standard API. The one you spotted, `compact-2026-09-04`, is required for background compaction, a beta Messages API feature on select models that summarizes a conversation while it continues. In the Python SDK you pass it in the `betas` list:

```python
import anthropic

client = anthropic.Anthropic()
response = client.beta.messages.create(
    model="claude-opus-5-6",
    max_tokens=8192,
    betas=["compact-2026-09-04"],
    messages=[{"role": "user", "content": "Which fields should a Recipe table have?"}],
)
```

On Amazon Bedrock (bedrock-runtime), this beta is sent in the InvokeModel request body.